A car-rental company is launching a roadside-help assistant and wants it in a fresh workspace, encrypted with the same AWS KMS key that already protects the booking workspace. The key policy names the workspaces allowed to use the key. The developer tries to add the new workspace to the policy first and discovers there is no identifier to type.

The order matters when reusing a customer-managed encryption key (CMEK) on Claude Platform on AWS with a policy that lists workspaces. A workspace receives its compartment ID and its ARN at creation, so the developer creates it first, without the key. Next comes the policy edit, using the **Compartment ID** shown under **Encryption key** on the Claude Console's Data retention page and the workspace ARN, whichever the lists need. Attaching the key comes last and can't be undone.